Two situations became visible in telemetry for third-party deployments with Claude Desktop v2.26454.0 (2026-10-06). One was an SSH host not running the sandbox requested by the configuration, which sent an event to the OTLP collector. The other was any import of Claude.ai history, by file or by sign-in, with the originating organization named when the built-in Claude.ai sign-in was used. Imports were recorded at log level `info` in the desktop OpenTelemetry export as `desktop_claude_ai_import`.